A quality engineer is looking for repeat defects on a bracket. One defect report names a different part from the job it refers to, and another is dated before that job had made anything.

The data-consolidate skill in Anthropic's Claude for Manufacturing plugin runs two checks on the `ncrs` tab, which holds nonconformance reports (NCRs). `ncr_part_differs` fires when the NCR's part is not the part the ERP holds for the production work order it cites. Both parts are shown, and the NCR's part label is not trusted for same-part history, so he can't count on that label when tallying repeats.

`ncr_dated_before_wo` fires when the NCR is dated before the first output recorded for the work order it cites. Both dates are shown, and that NCR is not used to date the defect.